Connecting to the organization's provider changes what a Claude for M365 error report contains for some users. From then on, reports use the third-party platform rules: after the sign-in has loaded, each holds only the error type, the code location, the add-in's version, the Office app with its platform and version, the sign-in type, and the name of the built-in tool that failed. Before the connection, the Claude account sign-in rules govern. This switch applies to members of deployments managed from the Enterprise Admin Console.